**How many round trips before Claude answers from memory?**

*I'm sketching the control flow for a support bot. With the Claude API memory tool, does the stored information reach Claude in a single step?*

A typical interaction with a Claude 4 or later model takes more than one exchange:

1. The user makes a request, such as "Help me respond to this customer service ticket."
2. Claude calls `view` on `/memories`.
3. Your application returns the directory listing.
4. Claude calls `view` on relevant files, for example `/memories/customer_service_guidelines.xml`.
5. Your application returns the file contents.
6. Claude uses that memory to respond.

Claude's calls arrive as `tool_use` blocks, and your application answers with `tool_result` blocks. Build a loop that keeps sending results back so that Claude can continue.